Two programs at an architecture firm need credentials for Claude. One is a terminal helper that a single developer runs on his own laptop to tidy meeting notes. The other is a drawing-revision digest that runs unattended and serves the whole office. His first idea is to paste his own secret into both.

Claude Platform has a Developer API key type for each case. When a tool that only you run asks for a key, use a personal key, so the terminal helper gets one. When a shared or unattended workload has to use a key, give it a service account key.

The reason is staff turnover. A personal key stops working when its owner leaves the organization or is removed from it, which would take the office digest down. A service account key doesn't stop working when one person leaves. An organization admin creates it.